**Forward-compatible handlers for Compliance API sessions**

A forward-compatible handler for Compliance API sessions (Claude Enterprise) follows two rules: it passes through `product_surface` values that it does not recognize, and it ignores fields that it does not expect. `product_surface` names the product a session came from, and these rules keep the integration working as new product surfaces ship. In this Python function, `session` is a parsed session object:

```python
def to_record(session):
    # Copy only the needed fields; keep any product_surface value as is
    return {
        "id": session["id"],
        "product_surface": session["product_surface"],
    }
```